The structural bucket of `/claude-api hillclimb` failure categorization is recognized by any of three signs. First, the artifact being tuned in the Claude-powered app already contains the needed content, yet the model did not reach it. Second, the same review finding comes back round after round. Third, a single dimension of the eval, such as one language or one provider, underperforms whichever feature a round targets. The first sign separates it from an artifact gap, where the model never had the fact at all.